# Worked example: reading Claude Approvals activities

Two activity types in the Claude Compliance API feed (GET `/v1/compliance/activities`) describe organization-level changes to Claude Approvals. Consider this record, shown with illustrative numbers and without its `actor`:

```json
{
  "type": "claude_code_approvals_org_policy_updated",
  "enabled": true,
  "github_account_id": 4821,
  "ghe_configuration_id": null,
  "github_repository_id": null,
  "repository_ghe_configuration_id": null
}
```

This type is recorded when an admin changes the organization policy setting of Claude Approvals for one GitHub organization, either whether its policy applies or which repository holds it. The fields read as follows:

- `github_account_id` is the numeric GitHub ID of that GitHub organization, here 4821.
- `enabled` is true, so the policy applies after the update.
- `ghe_configuration_id` would hold the ID of the GitHub Enterprise Server configuration the organization is on. Null means github.com.
- `github_repository_id` would hold the numeric GitHub ID of the repository that has the policy after the update. Null points to the GitHub organization's own `claude-config`.
- `repository_ghe_configuration_id` identifies the GitHub Enterprise Server configuration of the policy repository. It is null for github.com and also wherever `github_repository_id` is null, as here.

The record therefore says that a github.com organization's policy now applies and lives in its own `claude-config`.

The second type, `claude_code_approvals_org_settings_updated`, has a wider reach: Claude Approvals was set to on or off for the whole Claude organization. Its actor explains the origin. A person set it in the organization's settings, a `system_actor` indicates that a policy file in one of the organization's repositories turned it on, and an `anthropic_actor` indicates that Anthropic staff turned it off. The system and Anthropic cases occur only where the organization had no saved value.